**I saw a claim that Zoom's meeting summaries got 14% more accurate with Claude. Was that from an independent benchmark?**

No, the number is Zoom's own. Anthropic's case study on Zoom reports that Zoom AI Companion, the company's AI assistant, achieved a 14% accuracy improvement in meeting summaries "based on Zoom's internal testing". The gain came with the addition of Claude to Zoom's federated approach, the arrangement in which Zoom uses Claude alongside other third-party models. The figure applies to the accuracy of meeting summaries specifically, and the case study lists it as an outcome that enhanced the quality of post-meeting documentation.